The Expo plugin's listing in the Claude marketplace on claude.com shows two entries besides its skills: `PostToolUse` and `UserPromptExpansion`. For `PostToolUse`, the listing gives the description "Runs after a tool call." Both entries appear in what is included with the plugin, after its EAS skills such as `eas-update` and `eas-hosting`.